Sometimes the instructions for a custom Claude skill outgrow a single skill.md, the core file that every skill directory contains. Material needed only in particular scenarios is a typical cause. The fix is to move that content into extra files within the same skill directory and then refer to each one from skill.md, because the reference helps Claude judge whether the resource is needed when it runs the skill. A supplemental file of this kind might be called REFERENCE.md.